A legal operations manager has just finished answering setup questions and wants to open the saved answers to read them over. The `cold-start-interview` skill of the `employment-legal` plugin, part of the claude-for-legal repository, writes the completed practice profile to this config path:

```
~/.claude/plugins/config/claude-for-legal/employment-legal/CLAUDE.md
```

He does not have to create the folders himself, because the skill tells Claude to create parent directories as needed. The layout of the file comes from a template in the plugin's own folder, `${CLAUDE_PLUGIN_ROOT}/CLAUDE.md`, which Claude uses as the scaffold for the profile's headings. The two files share a name but do different jobs: the one under the plugin root supplies the structure, and the one at the config path holds his answers. The plugin's README says the stored configuration survives plugin updates.